The Cube MCP server supports scenario modeling in Claude. A user can duplicate a scenario in Cube and test assumptions on the copy without touching the plan of record. The server's tools include `duplicate_scenario`. The Cube Software listing in the Claude marketplace places this capability under the heading "Evaluate what should change."